**I've set up a few of these integrations before. Am I right that the Sonatype Guide plugin talks to a server that Sonatype runs?**

Yes. The Sonatype Guide plugin for Claude Code connects to an MCP server that Sonatype hosts, and MCP is the channel between Claude Code and Sonatype's software supply chain intelligence platform. That hosted server gives access to Sonatype's component database, which the plugin's Claude marketplace listing calls comprehensive. To reach it, the plugin authenticates with an API token from guide.sonatype.com.